Each new application in the identity provider needs an IT ticket at a bike-share operator, and approval takes weeks. The engineer who runs the company's self-hosted Claude Managed Agents server already went through that once so developers could log in from the command line. Now dispatch analysts want to sign in through a browser, and she is drafting a second ticket.

She can reuse what she has. The console on a self-hosted Claude Managed Agents server signs people in through the application registered for terminal login. That is the native ("public") application with no client secret, whose ID is stored as `login_client_id` in the issuer entry, the identity provider's block under `auth.issuers` in the settings file.

Sharing the application does not complete the job. The console has a sign-in setup of its own, which she still has to finish.